**Handing an auction house's agent two lookups and unlimited patience**

Cataloguers at an auction house work with a Claude Managed Agents session in bursts, often leaving to examine a lot. Their Go backend has two functions, one for past sale prices and one for lot records, that the agent should be able to call with no inactivity cutoff.

Both needs are fields of `anthropic.SessionToolRunnerOptions`, the settings for the Go SDK's session tool runner, which executes allowed custom tool calls.

```go
opts := anthropic.SessionToolRunnerOptions{
    Tools:   []anthropic.BetaTool{pastSales, lotRecord},
    MaxIdle: anthropic.Ptr(time.Duration(0)),
}
runner := client.Beta.Sessions.Events.NewToolRunner(runCtx, session.ID, opts)
```

`Tools` is a `[]anthropic.BetaTool`. Build each entry with `toolrunner.NewBetaToolFromJSONSchema` and give it the name that the tool has on the agent. `MaxIdle` takes a pointer, and a pointer to a zero duration means no idle timeout. Run the latest SDK, because an older runner can run a denied call.